Ambient sounds or the wrong spoken content are what a video prompt yields when a script is summarized as something like "speaking enthusiastically" and the actual lines are left out. The cause given is that Seedance, Kling and Veo3 with native audio build their dialogue track from the speech quoted in the prompt, so the words need to appear there unchanged. This claim is made by the QuickDesign skill in its reference file `script-and-duration.md`, which gives it as the reason for keeping scripts verbatim.